**Primitive exclusion as a safety property**

Primitive exclusion is the deliberate omission of tool, resource and prompt definitions from MCP Server Cards, the static metadata documents describing remote Model Context Protocol (MCP) servers. SEP-2127 (created 2026-01-21, Final, kept as a historical record) treats the omission as a safety property. With no primitives in the card, clients cannot trust a static manifest for access-control or safety decisions. Primitives are always validated at runtime through the standard list operations: `tools/list`, `resources/list` and `prompts/list`.